**My understanding is that clinical-note-extract marks past conditions as inactive when it exports to FHIR. Have I got that right?**

Yes. The clinical-note-extract skill, part of Anthropic's anthropics/healthcare repository, labels each finding with a `temporality` value describing when it applies. In the optional FHIR export, that axis maps to `Condition.clinicalStatus`: `historical` becomes `inactive`, and `current` becomes `active`. The axis has a third value, `hypothetical`, which falls outside this mapping because the skill lists no native FHIR field for it. The separate `presence` axis goes to a different element, `Condition.verificationStatus`.